`user_id` on the Claude Compliance API activity `extra_usage_spend_limit_created` is a deprecated, optional field. It contains the tagged ID of the admin who performed the action of creating the usage credit spend limit. It does not identify the target member, meaning the member the limit is aimed at. For that lookup, use the same activity's `spend_limit_id` field, which holds the tagged ID of the spend limit.